A request that deletes a Plugin's installation setting in a Claude Enterprise organization can go without a beta header, on one condition: it then has to include `anthropic-version`, for example `anthropic-version: 2026-10-21`. Clients that do send the beta header are still served, since the Plugins API accepts it as optional on the Remove Plugin Installation Setting endpoint. The header in question is `anthropic-beta: ce-plugins-2026-09-01`.